**Q: `claude plugin marketplace add` refused my marketplace named `constructor`. It's a perfectly ordinary word. Bug?**

It's intended behavior in Claude Code v2.1.296 or later. A plugin marketplace can't be named after a member that every JavaScript object has. The seven affected names are `constructor`, `hasOwnProperty`, `isPrototypeOf`, `propertyIsEnumerable`, `toLocaleString`, `toString`, and `valueOf`. When a marketplace uses one, `claude plugin marketplace add` refuses it with `Claude Code reserves this name and cannot register a marketplace under it`. To fix it, change the `name` field in `marketplace.json`, the file that defines the marketplace, and then run the add command again.